Permission rules that allow Bash or PowerShell commands can be suspended while Claude Desktop on 3P (third-party mode) is in Auto mode. The result is that a larger share of the commands Claude runs has to wait for Auto mode's check on risky actions. An administrator gets this behavior from the one boolean inside the `autoModeRules` managed-configuration object (since version 6.28899.2), which is named `classifyAllShell`.